**Q: A teammate added a workspace to our telemetry destination by hand, outside Terraform. Terraform will just leave that alone, won't it?**

By default it won't. For the `anthropic_beta_telemetry_destination` resource in the Anthropic Terraform provider, a workspace added to or removed from the destination's list outside Terraform shows up in the plan, and the apply undoes that change. Undoing it can start or stop that workspace's export of spans, so the effect reaches your collector.

If the list is meant to be managed outside Terraform, tell Terraform to ignore it by setting this in the resource block:

```terraform
lifecycle { ignore_changes = [workspaces] }
```

The `workspaces` argument is the one that decides which of the organization's workspaces the OpenTelemetry destination covers.